The `budget_reached` pause in Claude Managed Agents happens when a session arrives at its budget. For as long as the pause lasts, the session accepts only settle events, which makes it one of two exceptions to normal message queueing (the other is `stop_reason: requires_action`). The way out is through the budget itself: the developer changes the session's budget or removes it, and either action lets the session resume.